**Matching a coding task to a text editor command**

Consider a request to tidy a small Python project through the Claude Messages API. Finding out what sits in `src/`, or reading a module, is a job for `view`. Correcting a line that already exists calls for `str_replace`. A comment placed at a chosen spot, with the surrounding lines left alone, goes through `insert`. A test file that the project lacks comes from `create`. All four commands belong to one tool, the text editor tool, declared with the type `text_editor_20250728` and the name `str_replace_based_edit_tool`.